Exploring data through a figure, rather than only viewing it, takes a few specific controls. You can ask Claude to let you pick what is displayed and compared, to step or play through the data, and to reveal the underlying values when you click any point. A follow-up request asks Claude for one question answerable only by playing with the figure. These suggestions appear in the visualization lesson of AI Fluency for Scientists, Claude Academy's beta course.